**`raw` as the route to HTTP responses in the PHP SDK**

`raw` sits between a resource and its method in the Claude API PHP SDK, and calling through it returns the HTTP response. It is available as `$client->messages->raw` and, for beta calls, as `$client->beta->messages->raw`, which works the same way and accepts `'betas'` among its keys. A method named `withRawResponse()` does not exist in this SDK.

```php
$response = $client->messages->raw->create([
    'model' => 'claude-opus-5-6',
    'maxTokens' => 1024,
    'messages' => [['role' => 'user', 'content' => 'Hello']],
]);
```